**Q: I'm writing a job that changes served versions for a lot of our plugins while another job uploads new ones. Each endpoint gets its own rate limit, right?**

They share one. The Update Plugin endpoint (`POST /v1/organizations/plugins/{plugin_id}`) in the Claude Enterprise Plugins API is limited to 60 requests per minute per organization, and that limit is shared by all Plugins API requests that create, change, or delete something. Your uploads and your version changes draw on the same allowance, so pace the two jobs together to stay within 60 such requests a minute. Remember as well that every successful Update Plugin call pins that Plugin's served version, which cannot currently be undone.